**`top_p` and `top_k` missing from the new SDK?**

Upgraded to the latest major version of the Anthropic SDK. Can't find `top_p`, `top_k`, or `temperature`. Renamed? Should I send them through raw HTTP?

**Answer:** They were removed, and raw HTTP on the new API version won't bring them back. The latest major versions of the SDKs and the `ant` CLI no longer have these three sampling parameters because Claude API version `2026-10-21` rejects them. Any Messages request or Message Batch request on that version that includes `temperature`, `top_p`, or `top_k` returns a 400 error. The value makes no difference: sending a parameter at its default fails too. Delete all three from your request-building code, including any shared config that fills them in automatically.